Moving between the Claude API, Claude Platform on AWS and Claude Models on Google Cloud (Anthropic managed) does not change the maturity level of rubric-graded agent work, since all three supported platforms offer it in beta. The capability in question is defining outcomes in Claude Managed Agents, which has an agent iterate toward a described end result. Its beta header is `managed-agents-2026-04-01`.